**Read-only data on an MCP server: tool or resource?**

*Q: My MCP server lists which meeting rooms are free. It only reads data, and resources are the read-only type, so that's a resource, isn't it?*

Make it a tool. Being read-only doesn't settle the choice. What matters is that Claude looks this data up during a task. Claude can call an MCP tool whenever the task needs fresh data, whereas a resource that a person attached shows the data as it was when the message was sent. Rooms get booked all day, so Claude has to check availability while it is booking one. That is why a room booking server offers `find_available_rooms` as a tool even though it changes nothing.